An airline's internal session reader has a "load the rest" routine that refetches a Claude Code transcript whenever a block is flagged as cut short. For some sessions it loops forever.

The flag, `"truncated": true` in Compliance API local session transcripts (Claude Enterprise only), has several causes, and a refetch helps with just some of them:

- A `tool_use` or `tool_result` block hit `tool_use_input_max_bytes` or `tool_result_max_bytes`. The string ends on a character boundary with a suffix such as `…[truncated; pass tool_result_max_bytes=-1 for the server max]`. Raising the cap returns more, up to about 1 MiB.
- A `text` block reached its fixed limit of about 1 MiB. No parameter lifts it.
- The block is the bracketed note opening a marker or client-asserted message, such as `[system prompt content not shown]`.

The routine should refetch once with `-1`, for tool blocks only, and then stop.